**The `type` field of `DeletedMessageBatch`**

`type` is a field of `DeletedMessageBatch`, the object that the Claude API returns after a successful `DELETE /v1/messages/batches/{message_batch_id}` request. It states the deleted object type. For Message Batches its value never varies: it is always the string `"message_batch_deleted"`, which is also the field's default. In the JSON response body the field appears as:

```json
"type": "message_batch_deleted"
```